One million input tokens can be billed at several rates on Claude Opus 4.5, depending on how they are handled. Sent as ordinary input they cost $5. Written to the prompt cache they cost $6.25 for the 5-minute option or $10 for the 1-hour option, and read from the cache they cost $0.50. A million output tokens cost $25. Halving both the input and the output rate, to $2.50 and $12.50, is the effect of the Batch API.